Two oddities appear in the logs of a museum audio-guide chatbot after its move to Claude Haiku 5.5. Responses sometimes open with a block that carries no text, and the same exhibit descriptions now count as more tokens. Both match how the model was released on October 7, 2026.

Adaptive thinking is on by default on Claude Haiku 5.5, so a response can begin with `thinking` blocks. Code that treats the first block as the answer should look for the reply after them. The text of those blocks is omitted unless the request sets `thinking.display` to `"summarized"`, which the developer can do to see it while debugging.

The higher counts come from the tokenizer: Claude Haiku 5.5 uses one that produces more tokens for the same text. Token estimates measured on Claude Haiku 4.5 should be measured again on the new model.